**Could someone paste the whole command sequence for rotating an MCP tunnel token with Workload Identity Federation? I keep missing a step.**

Here it is for MCP tunnels on Claude Platform (research preview), deployed with Docker Compose and programmatic access. Work inside `mcp-tunnel/`, and increment `--token-version` in the `setup` service of `docker-compose.yaml` first, since an unchanged value blocks rotation.

```bash
export ANTHROPIC_FEDERATION_RULE_ID=fdrl_...
export ANTHROPIC_ORGANIZATION_ID=00000000-0000-0000-0000-000000000000
export ANTHROPIC_IDENTITY_TOKEN=...

docker compose run --rm setup

export TUNNEL_TOKEN=$(sudo cat data/tunnel-token)
docker compose up -d cloudflared
```

Replace the zeros with your organization ID, and mint the identity token fresh. Two variables are conditional and go before the setup run: `TUNNEL_ID=tnl_...` only if you set it during install, and `ANTHROPIC_WORKSPACE_ID=wrkspc_...` if your federation rule is workspace-scoped.